`workflows` is the member of the `multiagent_20261001` block that controls dynamic workflows on a Claude Managed Agents (beta) agent. Enabling it grants the ability to start runs, and the agent should also be prompted to use that ability. Always pair it with a `system` prompt line stating when a run is called for, as in this Python example:

```python
agent = client.beta.agents.create(
    name="Source Checker",
    model="claude-opus-5-6",
    system="You check sources. When you're asked to check many sources, start a workflow run. Check one or two yourself, without a run.",
    multiagent={"type": "multiagent_20261001", "workflows": {"type": "enabled"}},
)
```

Users may also ask for a run in a `user.message`.